**When the Claude Science desktop app sends a job to our SSH host or Modal account, does Anthropic relay the files?**

No. Jobs, files, and queries go directly from the computer running the app, or from your own compute, without passing through Anthropic. That covers your SSH hosts, your Modal account, scientific model endpoints, cloud storage, and the external services called by local connectors (Featured and custom), sandboxed code, and remote jobs. There is a distinction to keep in mind: code and command output, connector results, and the contents of files Claude has read become part of the conversation, which the app sends to Anthropic whenever Claude responds. The standalone app has closed, and Claude Science is now in Claude.